A syntax error like `unexpected EOF while looking for matching` in the Bash tool's output, after Claude Code on Windows runs a very long command, is the usual sign that the command was truncated. Truncation can affect commands from roughly 7,000 characters up, and also shorter ones containing many quotes, when the split into multiple Git Bash arguments is turned off. The remedy is for the developer to ask Claude for several shorter commands in place of the long one. The setting that turns off the split is `disableWindowsBashCommandSplit`, set to `true` in an organization's managed settings (Claude Code v2.1.319 or later).